**Datadog event query and search endpoints**

`GET /api/v1/events` queries the Datadog event stream using `start` and `end` in Unix seconds, plus `priority`, `sources`, `tags` and `unaggregated`. `POST /api/v2/events/search` is the v2 search and takes this body:

```
{"filter":{"query","from","to"},"sort":"-timestamp","page":{"limit","cursor"}}
```

`GET /api/v2/events` runs that same search through query params such as `filter[query]`. These endpoints are documented in the datadog-api skill of Anthropic's claude-tag-plugins repository.